**The `iss` callback parameter**

`iss` identifies the issuer of a sign-in in Sign in with Claude, which is in beta. It arrives URL-encoded in the callback's query string, as `iss=https%3A%2F%2Fidentity.anthropic.com%2Fusers`. Once decoded, it has to equal `https://identity.anthropic.com/users` exactly. That value holds even though `auth.claude.com` is the host that sends the redirect. A Python back end with the decoded query parameters in `params` tests it like this:

```python
if params.get("iss") != "https://identity.anthropic.com/users":
    raise ValueError("iss does not match")  # redirect to your error page
```